A news monitoring agent runs many searches per session on Claude Opus 5 with thinking disabled. Sometimes a turn ends without any error, yet no search ran, and the reply contains what looks like a search call typed out in the prose. Later turns in that session go wrong too.

With thinking disabled, Claude Opus 5 occasionally writes a tool call into its user-facing text and emits no `tool_use` block, the structured form of a tool call. The turn completes normally and the call never runs. In an agentic loop, the leaked text stays in the conversation history, which is why later turns are affected. The problem is most common on tool-heavy workloads such as search.

The primary mitigation is to keep thinking enabled and use a lower effort level, such as `low`, to control token cost.